**How Cowork reaches local files**

Cowork, a workspace in Claude, gets to the files on your computer through the Claude Desktop app when the task is started from that app. This access works while the app is open. Nothing has to be copied and pasted into the conversation. The files that Claude uses for the task are processed on Anthropic's servers.